**The `allow` verdict in srt-proxy**

An `allow` verdict from the decider process tells `srt-proxy`, Anthropic Sandbox Runtime's standalone proxy, to forward a request after removing `removeHeaders` and setting `setHeaders`.

```json
{"t":"verdict","id":7,"action":"allow",
 "setHeaders":{"x-tenant":["a"]},"removeHeaders":["x-api-key"],
 "cred":"api","credential":"<1-8 KiB of printable ASCII, no spaces>"}
```

Names match case-insensitively, with `-`, `_` and `.` counted as one character, so every spelling the client sent is removed. An allow may not set or remove a framing header: `host`, `content-length`, `transfer-encoding`, `connection`, `upgrade`, `te`, `trailer`, `keep-alive` or `proxy-connection`. It may set a credential header only through `cred` and `credential`.